**Connectors and skills in Claude**

Connectors and skills are two building blocks of an organization's Claude rollout. A connector makes data accessible to Claude by giving it access to a tool that teams already use, such as Google Drive, Slack, Salesforce or GitHub. A skill is a set of instructions that tells Claude how to do a specific task. Skills are not limited to small jobs: they work for simple tasks and for multi-step workflows alike.